At two in the morning, an on-call engineer for a webinar business is paged. The dashboard shows a wall of failed requests, and the status codes are all Kwame has to go on.

The fast decision tree in the Zoom plugin's REST API runbook, a partner-built file in Anthropic's knowledge-work-plugins repository, turns a status code into a short list of suspects:

- **401 or invalid token** points to a wrong OAuth flow, an expired token or a scope mismatch.
- **404-like behavior** points to a wrong endpoint path or version, or a wrong resource ID.
- **429 spikes** point to a missing backoff or queue strategy.

Kwame's failures are bursts of 429 responses from the Zoom API. Following the tree, he looks at whether the integration backs off between retries and whether its calls go through a queue.